# Questions about saving Inference hooks settings

Inference hooks let a Claude Enterprise organization send prompts, tool calls and, in beta, files to its own AI security server for an allow or deny verdict. Owners and Primary owners configure them in claude.ai, where controls save in different ways.

**What is in place after the endpoint is first saved?**
**Mode** starts at **Allow the request**, so a request proceeds uninspected when the server can't deliver a verdict. The prompt verdict timeout starts at 5,000ms.

**I picked a new Mode and saw no save step. Did it stick?**
Yes. **Mode** saves the moment an option is selected. A new prompt timeout is different and needs **Save changes**.

**Can I edit a timeout while its check is off?**
Both timeouts allow it. **Prompt verdict timeout (ms)** stays editable with **Check prompts and tool calls** off, since **Test connection** and the circuit breaker's recovery checks rely on it too. Files have a separate value, **File verdict timeout (ms)**, under **Check files**, and it can be set while that switch is off. It accepts 1 to 10,000ms, defaults to 10,000ms, and saves with **Save changes** or Enter. Its budget spans the entire exchange, sending the frame included, and a later verdict counts as an unreachable server. A new file timeout reaches every Anthropic server in about a minute.

**Why did a request go uninspected just after I enabled enforcement?**
Turning on **Enforce verdicts** also takes about a minute to reach every Anthropic server, and requests already in flight finish under the old setting.

**Does turning Enforce verdicts off erase anything?**
No. All checks stop within about a minute, and the configuration is kept. While it is off, no check switch sends anything to the server.